**Built-in and developer-built parts of an always-on agent on Claude Managed Agents**

William Hu's guide "Building always-on agents," published for the Claude Platform on November 13, 2026, divides the parts of an always-on agent built with Claude Managed Agents into two groups. An always-on agent is one that keeps state across sessions and takes actions without direct supervision.

| Part | Role | With Claude Managed Agents |
|---|---|---|
| Schedules | Scheduled work that waits until it is due | Built in |
| Memory | Carries what the agent can't look up again across runs | Built in |
| Permissions | Decide whether a tool call proceeds, is blocked or waits for approval | Built in |
| Session and run | The transcript, and the period of work done inside it | Built in |
| Follow-up timers | Wake the agent again later | Developer builds |
| Event inbox | Holds events ready to start a run | Developer builds |
| Outbox | Holds outgoing messages until delivery | Developer builds |

The timers primitive, which covers both schedules and follow-ups, falls on both sides of the line. Schedules come with Claude Managed Agents, and follow-up timers do not. The built-in half also has its own route: a scheduled deployment bypasses the event inbox and starts a session directly.

The developer-built parts matter because of how Hu says the five primitives (event inbox, timers, memory, permissions and outbox) connect into a cycle. A run can set a timer that brings the agent back at a later time, and a user's reply to a message returns to the inbox as an event. With Claude Managed Agents, the follow-up timer, the outbox and the inbox involved in those two return paths are all the developer's to build.